Nobody on the crop-insurance quoting team ever wrote a region into their deployment scripts. Their Python code used `AnthropicBedrock`, the client for Amazon Bedrock, and it fell back to `us-east-1` when nothing was set. Now they are trying `AnthropicAWS`, the Python client for Claude Platform on AWS, which Anthropic operates on AWS infrastructure, and the same scripts fail as the client is created.

The cause is a difference between the two clients. On Claude Platform on AWS the region is required, and there is no `us-east-1` fallback. The team has to state the region themselves, either in the `AWS_REGION` environment variable or as a constructor argument. The workspace ID, `ANTHROPIC_AWS_WORKSPACE_ID`, is required in the same way.

```python
from anthropic import AnthropicAWS

client = AnthropicAWS()  # reads AWS_REGION and ANTHROPIC_AWS_WORKSPACE_ID
```